A museum-membership platform expected people adding its Claude connector to be offered a quick way to create an account. Nobody on the team has seen the offer yet, and they aren't sure where to begin looking.

That offer is the **Continue with Claude** dialog box of sign-up from your connector, part of the signing in with Claude beta. Diagnosis starts with whether Anthropic has turned it on, since it stays off for a listing until requested. If Anthropic turned it on less than 2 hours ago, the team should wait and try again.

Past that point, three areas remain. The person's account may be the cause, such as membership in a Claude Enterprise organization. The connector may be, for instance by displaying a form before connecting. Or it may be where the person connects, such as Claude for iOS or Claude for Android.